The QuickDesign UGC video pipeline orders its Seedance 2.0 reference-to-video calls around one dependency. Segment 1 is generated first, because the later segments need its audio as a voice reference. Segments 2..N do not depend on each other and run in parallel. Total wall time is roughly Segment 1's time plus the longest parallel segment plus concatenation, which the pipeline document puts at about 6-8 minutes for 36 seconds of output.